**Customer-managed encryption keys in Claude**

Anthropic encrypts data in Claude by default. A customer-managed encryption key, abbreviated CMEK, changes where the key for some of that encryption comes from. The organization provisions an encryption key of its own, and Anthropic uses that key to encrypt certain data in Claude.

The arrangement divides the work between two parties. The customer supplies the key, and Anthropic performs the encryption with it. The key is provisioned in the organization's own key service at its cloud provider, which can be any of these three:

- AWS KMS
- Google Cloud KMS
- Azure Key Vault

The word "certain" matters when describing what the key protects. CMEK applies to particular kinds of data in Claude, and a team's chats, projects, and files are examples of them. Those three are illustrations and do not form a complete inventory, so it would be inaccurate to say that the key covers everything in Claude or that it covers only those items.

Availability is limited in two ways. First, CMEK is offered on Claude Enterprise plans and on the Claude Platform. Second, it is offered to eligible organizations within those offerings, so being on an Enterprise plan or using the Claude Platform does not by itself establish that an organization can use it.

In one sentence: an eligible Enterprise or Claude Platform organization provisions a key in AWS KMS, Google Cloud KMS, or Azure Key Vault, and Anthropic encrypts data such as chats, projects, and files with that key.